An existing file gets replaced if a Files API download is saved to the same path. A Rust program saving a file that Claude created should therefore decide on the destination itself and not take it from the name that the file carries. This overwriting is the behavior of `save_to` in the Anthropic Rust SDK, whose `path` argument is the location that gets written.

```rust
client.files().download(file_id).await?.save_to(path).await?;
```